**Q: All sessions are finished on my Docker Compose install of self-hosted Claude Managed Agents. Can I shut the whole stack down right away and start the upgrade?**

Not right away, and not the whole stack. Idle sandboxes need time to save their memory store files. Find `CMA_SANDBOX_MAX_IDLE` in the old `.env` and wait 1 minute longer than that value. With the default, the wait totals 2 minutes.

Then, from the old Compose directory, stop only the sandbox service:

```bash
docker compose stop sandbox
```

If you use the egress gateway, include its service:

```bash
docker compose stop sandbox cma-egress
```

Everything else keeps running. The database backup comes next, and it needs the stack's database to be up.